**Q: I'm writing onboarding steps for teammates who use the `ant` CLI with the Claude API. Can the login go straight to the right workspace, so nobody clicks the wrong one in the browser?**

Yes, pass the workspace ID at login. On its own, `ant auth login --profile <name>` logs in under a named profile, creates that profile if it doesn't exist yet, and shows an organization/workspace picker in the browser. Adding `--workspace-id` binds the profile directly to that workspace and skips the picker:

```sh
# with the picker
ant auth login --profile team
# bound directly, no picker
ant auth login --profile team --workspace-id wrkspc_01...
```

No separate step is needed to create the profile. Mention in your instructions that a login naming a profile also makes it the active one.